Ten tools make up the Claude marketplace listing for Adspirer Social Ads. The names with read and write endings are `meta_ads_read`, `meta_ads_write`, `tiktok_ads_read` and `tiktok_ads_write`, one pair per ad platform. Four more start with the same prefix: `get_connections_status`, `get_meta_campaign_performance`, `get_tool_schema` and `get_usage_status`. The remaining two that Adspirer Social Ads exposes are `activate_ad_accounts` and `competitor_ads_research`.